A home-repair help bot guesses what happened by scanning Claude's wording: an apology suggests a decline, and a missing period suggests a cutoff. The guesses are often wrong.

Guessing is unnecessary, because every successful Claude Messages API response states why generation ended in `stop_reason`. The recommended habit is to check that field each time and send the response to a handler written for that value. In Python, with handler functions that the developer writes:

```python
def handle_response(response):
    match response.stop_reason:
        case "tool_use":
            return handle_tool_use(response)
        case "max_tokens":
            return handle_truncation(response)
        case "model_context_window_exceeded":
            return handle_context_limit(response)
        case "pause_turn":
            return handle_pause(response)
        case "refusal":
            return handle_refusal(response)
        case _:
            return next(
                (block.text for block in response.content if block.type == "text"),
                "",
            )
```

The last branch treats `end_turn` and any other value as complete, so add a `schema_enforcement_failed` case when using structured outputs or strict tools. Requests that enable Resumable Messages (beta) follow that feature's own steps for the five listed values.